**A deletion that neither the prompt nor the log may reveal**

A comment hidden from the organization can be permanently deleted with little trace on claude.ai's Security posture page. Beforehand, the prompt asking you to confirm generally says nothing about it. Afterward, the logged activity shows the action but not the loss of a comment. The action is clearing the attestation, the prompt is its confirmation, and the log is the Activity Feed.